Claude Managed Agents is a fully managed agent harness for running Claude as an autonomous agent. It launched in beta on April 8, 2026 and provides secure sandboxing, built-in tools, and server-sent event streaming. Through the API, a developer creates agents, configures containers, and runs sessions. At launch, every Claude Managed Agents endpoint required the `managed-agents-2026-04-01` beta header.